Reaching 720p in a Zoom meeting embedded on the web depends on the account, the server and the machine. Zoom Support must be contacted to enable it for the account, and the "Group HD" setting must be on in the Zoom profile. The server's Cross-Origin-Opener-Policy and Cross-Origin-Embedder-Policy (COOP/COEP) headers must make SharedArrayBuffer available. Low CPU usage and a solid internet connection are also needed. The Zoom plugin for Claude lists these as the HD requirements of the Zoom Meeting SDK for Web.